Carrying a token budget across compaction sometimes means telling the Claude API how much is left from an earlier request. The beta task budgets feature (header `task-budgets-2026-03-13`) offers an optional field for that purpose inside `task_budget`, named `remaining`, which falls back to `total` when absent.

```json
{"type": "tokens", "total": 64000, "remaining": 40000}
```

A client that sends the whole conversation again on each request should not also lower this value. Doing both gives a model like claude-sonnet-5-6 an under-reported figure, the countdown drops too fast, and the model stops before its real allowance is used.